Players of an online chess coach occasionally got a refusal, even though its requests to `claude-fable-5` listed two backup models. The developer wanted to know whether trying again later was worthwhile.

The coach uses server-side fallback, which has the API retry a refused request on another model. It is in beta (header `server-side-fallback-2026-07-01`) on the Claude API and on Claude Models on Google Cloud (Anthropic managed). In some cases no fallback runs. The response is then the previous model's refusal, and no later entry in `fallbacks` gets a turn, so the second backup doesn't step in for the first.

The field to read is `stop_details.recommended_model`. When the fallback model was rate limited or overloaded, this field holds that model's name. Causes such as an excluded refusal category leave it `null`, so the coach can log the two situations separately.